**Q: Who writes the conformance scenario for an MCP SEP, and in what language?**

Scenarios are authored in TypeScript. Under SEP-2484, the MCP proposal created 2026-03-27, the SEP's sponsor is responsible for ensuring a scenario gets written, which doesn't mean the sponsor must write it personally. In practice the SEP author is often in the best position, because turning the requirements into a test exposes ambiguities in the normative language, and those cost less to fix before the SEP reaches `Final` than afterward. Anyone unfamiliar with the conformance repository should start with its CONTRIBUTING guide. The requirement applies to Standards Track SEPs that introduce or modify observable protocol behavior.